Refreshing didn't help the sole infrastructure developer at a pottery-class directory, and she wants to send a useful report instead of "it's broken."

Her message on the Security posture page in claude.ai is "This attestation may have a comment that couldn't be loaded." When it survives a reload, the people to contact are her Anthropic account team.

One check helps separate the causes. She can ask another member who can attest whether the message shows for them. If comments failed to load for her, that member might get the page without it. If one stored comment cannot load, all members see it.

The warning against clearing still applies throughout. **Clear attestation** might not remove the message, and it deletes any comment on the attestation with no undo.